**Q: I remember that an overly long `drop` reason makes a Claude Code mod's hook fail, so the drop never happens. Do I still need to trim my reasons?**

The failure you remember is the behavior before Claude Code v2.1.292. A hook's `drop` reason, and the `deny` reason of a `config.set` hook, is limited to 4,096 characters. On earlier versions, a longer reason makes the hook fail.

On v2.1.292 or later, Claude Code cuts the end of a longer reason, and the drop or deny still applies. Trimming is still worthwhile if your mod runs on older versions. On newer ones, put the important words at the start of the reason, because anything beyond 4,096 characters is lost.